**`/code-review` in Claude Code: timing and usage**

`/code-review`, Claude Code's clean-context review of a change, runs in the background. It takes anywhere from seconds to a few minutes, and the findings arrive in your conversation when it finishes. Each review counts against your usage like any other task, so save the command for changes that deserve a second look.